Two services at a publishing company call Claude Opus 5.5 with the same long style guide. One omits any reasoning setting, and the other spells it out. The developer worries that the mismatch changes the answers or affects caching, and plans a refactor to make the requests identical. That difference needs no refactor.

Claude Opus 5.5 thinks by default, using adaptive thinking, where Claude determines whether and how much to think. On a model that thinks by default, sending this in a Messages API request is the same as leaving the field out, for behavior and for caching:

```json
{"thinking": {"type": "adaptive"}}
```

The equivalence holds only for models that think by default, such as Claude Opus 5.5, Sonnet 5 or Fable 5.2. On Claude Opus 4.8, omitting `thinking` turns thinking off, so the two requests would behave differently.